**Q: Someone shared a Claude artifact with me, but they used an email address that isn't the one on my Claude account. Am I stuck?**

Probably not. The Claude changelog announced on December 10, 2026 that an artifact invite can be accepted with the Claude account you already have, even when the invite went to an address you don't use with Claude. Two conditions come with that. First, the person who owns the artifact has to be on a Pro, Max, or Ultra plan; the requirement concerns the owner's plan. Second, company domain restrictions remain in force, so the change does not override them. If both conditions are met, the mismatch between the invited address and your account's address no longer blocks you from accepting.